The identity carried by a workload authorization grant is an agent's, not a user's. A grant is the short-lived JWT that a self-hosted Claude Managed Agents server signs and trades for an OAuth access token, and grants are a beta part of the agent identity feature. Because the access belongs to the agent, whoever can start that agent's sessions, or send messages to them, uses that access.